**Questions about keeping and removing files in the Claude Files API (TypeScript SDK)**

*How long does an upload stay around?*
A file uploaded to the Claude Files API for use in Messages API requests persists until it is deleted or until its optional expiry arrives. An expiry comes from `expires_in_seconds` at upload and can't be changed later. A message that references an expired file fails, and expiry isn't a guaranteed-deletion control.

*What removes a file on demand?*
One call in `@anthropic-ai/sdk`, given the file's ID:

```typescript
import Anthropic from "@anthropic-ai/sdk";

const client = new Anthropic();

await client.files.delete("file_011CNha8iCJcU1wXNR6q4V8w");
```

*Is there a charge for cleaning up?*
No. Deleting, listing and uploading are all free. The billed part is file content used in messages, which counts as input tokens.

*Which other calls manage existing files?*
`delete(fileId)` has three siblings on `client.files`. Enumeration is `list()`, a single file's metadata comes from `retrieveMetadata(fileId)`, and its content comes from `download(fileId)`.

*Older code sends the `files-api-2025-04-14` beta header. Is it still needed?*
It isn't. The Files API is out of beta, and its methods are called on `client.files` with no beta header. That form requires version 0.119.0 of the TypeScript SDK or a later one, so check the installed version when updating such code.

*Does this work on every platform?*
The Files API is unavailable on Amazon Bedrock and on Google Vertex AI.